**Q: I want to pull our organization's Claude spending into a script. Is there an endpoint for that, and does it break costs down by day?**

Yes on both counts. The Claude API has a Get Cost Report endpoint, which you call with a GET request:

```
GET /v1/organizations/cost_report
```

It returns a report of your organization's Claude API costs. The amounts are in USD, and they are aggregated into daily buckets, meaning that the costs are grouped and totaled by day. Before you build on it, note that Anthropic's documentation labels the endpoint "[Legacy]". Its full description there reads: "[Legacy] Get a report of your organization's Claude API costs in USD, aggregated into daily buckets."